**Confirming who finished an out-of-band MCP flow**

The person who finishes an out-of-band interaction in the browser, such as a third-party OAuth flow, has to be the same person who initiated the request. Confirming this is the MCP server's job, and untrusted input from the client, for example user input, cannot serve as the basis for the check. This is the identity verification rule for URL mode elicitation in the Model Context Protocol proposal SEP-1036, which was created 2025-07-22. Its status is Final, so later revisions are found in the current specification and changelog.